**Q: I check whether the first content block is a tool call and handle just that one. A reviewer flagged it. What should I be checking in Claude's response?**

Check `stop_reason`, then scan all of the content. In the Claude Messages API, a call to a client tool (a tool your application runs) is signaled by `stop_reason: "tool_use"`, and that response holds one or more `tool_use` blocks. Handling only one block misses the others when Claude calls several tools at once. In the Anthropic Python SDK, given a `response` from `client.messages.create`:

```python
tool_calls = [block for block in response.content if block.type == "tool_use"]
```

Your code runs the operation each block requests and replies with a `tool_result`. To ask for at most one call per turn, send `tool_choice={"type": "auto", "disable_parallel_tool_use": True}`.